Revenue trend (MoM) is a Cash & Finance measure in the business-pulse skill of Anthropic's Small Business plugin, comparing revenue month over month. By default, the skill shows green when the change is 0% or above, meaning flat or growing revenue. A change from -5% to 0% is yellow, and a drop steeper than -5% is red.